**Q: My check applies to several different workflows in Claude Code. I'm guessing it shouldn't be baked into any one skill?**

Your guess matches the advice in Delba de Oliveira's July 22, 2026 article on Claude Code verification loops. An embedded check fires automatically as part of one producing skill and belongs to that one workflow, so she says to skip the pattern for checks that span workflows. Make those standalone skills, which you invoke deliberately after the artifact exists and can call from any context. Her examples of standalone checks include a pre-commit security scan, a pre-PR accessibility audit, and license-header verification across a repo. The cost is that each invocation is still a turn you have to remember to take.